**Trimming a warranty assistant's prompt without raising the bill**

A developer maintaining a warranty assistant for an appliance retailer sends product specs, return rules and repair codes with every Claude API call. She wants to cut input spend and plans to strip the prompt down as far as possible.

The approach that fits is progressive disclosure: send the model what the task needs and let it fetch the rest, for example through a tool. The catch is that a smaller prompt prefix is not automatically a cheaper task. Material that used to be read inline may now cost discovery turns, in which the model fetches what it is missing. Spend on the Claude API is best measured as cost per completed task, so she should make one change at a time, run it against her eval (a set of scored test cases), and keep or revert it based on both cost and accuracy.